To save memory, Dmitri's chat client throws away its record of an instruction package right after inserting the instructions into the conversation. Ten turns later the model asks for a supporting template, and the client has nothing to check the file against.

SEP-2640, the MCP Skills Extension proposal (created 2026-04-23, status Final), settles how long that record must be kept. A host such as his client is "acting on" a skill from the moment it loads the skill's `SKILL.md` into the model's context until, at the earliest, that `SKILL.md` leaves context. Hosts MAY hold this window open longer, but never shorter. For the whole window, the host holds the entry from which it loaded the skill, with its `uri`, `frontmatter` and `resources`. Dmitri should keep the entry at least as long as the instructions remain in context.